Links to earlier chats are available in Claude Desktop when the organization deploys it with its own model provider. In a chat or task on the user's computer, the user asks Claude for a link to a chat that Claude found. Claude supplies the link, and selecting it opens that earlier chat.